A two-person startup making a recipe app has a Claude Console account and wants to manage plugins from a script. Each call comes back with `400` and the text `this endpoint is not supported for this organization type`.

The Plugins API is for Claude Enterprise organizations only, and that message means the organization is not one. Editing the request will not help.

Other causes of `400` are fixable. The input may be invalid, the operation may not apply to that plugin or marketplace, or the endpoint may not recognize a query parameter.

A request that does not send the `ce-plugins-2026-09-01` beta faces further checks. It gets `400` if its `anthropic-version` header is missing or invalid. It also gets `400` if it sends a beta that the API does not recognize, a beta that the organization has no access to, or two betas that conflict.